**Finding who sent an event to a remote session**

Events reach a remote session from several origins, and the Claude Compliance API transcript identifies each in its own way. A Slack user account carries a `user_id` under type `slack_user`, a Slack bot carries a `bot_id` under `slack_bot`, and a source the session subscribed to carries a `name` under `subscribed_source`. Events from the server itself use `server`, and origins not yet described by this API version use `unknown`. Wake-ups, reactions from several people and some bot posts may have no single recorded origin, which gives null. All of this is read from the `sender` field of a `poll_event` delivery.